**How do EFS and ZDR relate to each other?**

*Newcomer here. Both acronyms show up together on Claude Platform. Are they two separate features?*

Enterprise Frontier Safeguards (EFS) is a form of Zero Data Retention (ZDR). Launched in beta on November 23, 2026, it provided ZDR to eligible organizations that use Claude's most capable models.

Under EFS, Anthropic doesn't retain your prompts and responses. Encrypted copies of them still exist: they are called Sealed Safety Data, and they go to a bucket in your organization's own cloud account.

Where that data is stored decides whether a workspace counts. A workspace on Anthropic-managed storage is not on EFS, because in that case Anthropic is the one storing the workspace's Sealed Safety Data. The EFS Setup guide explains how to get access.